**Rebuilding the same deck next quarter**

The request that produced this quarter's territory review can produce the next one too. Return to the Claude chat where the deck was built, ask Claude to save the approach under a name like territory-review, and list the steps to repeat: ask for the quarter, use the same reports and stage definitions, cite pull dates, close with assumptions. Once Claude is done, save the result. What you have made is a skill, a stored set of instructions for a single task. Users whose skills are turned off should hold on to the original prompt and send it again.